While building a table of peer companies for a class, a business school teaching assistant wonders how to mark the point where the companies end and the summary figures begin. Her draft has a bold banner row above the medians in each block.

The comps-analysis skill in Anthropic's financial-services GitHub repository, which teaches Claude to build comparable company analyses ("comps"), handles this differently in its optional Excel formatting checklist. It calls for one blank row between the company data and the statistics rows, and that row provides the separation. It also says there should be no separate "SECTOR STATISTICS" or "VALUATION STATISTICS" header rows.

Following it, she deletes her banners. Each block then lists its companies, leaves a single empty row, and continues directly with rows such as Median, 75th percentile and 25th percentile. The checklist as a whole is optional and can be adapted to user preferences.